**How to plan a server-side Zoom integration with the Zoom plugin for Claude**

These steps follow the `zoom-general` skill in the partner-built Zoom plugin, published in Anthropic's knowledge-work-plugins repository.

1. **Settle the Rivet question first.** The skill has an optional planning checkpoint for a server-side integration that combines auth, webhooks and API calls. It tells Claude to explain that "Rivet SDK is a Node.js framework that bundles Zoom auth handling, webhook receivers, and typed API wrappers," and then to ask: "Do you want to use Rivet SDK for faster scaffolding, or do you prefer a direct OAuth + REST implementation without Rivet?"

2. **Chain skills from the answer.** A yes chains `rivet-sdk` + `oauth` + `rest-api`, where `rivet-sdk` is the skill for server-side integrations built with Rivet. A no chains `oauth` + `rest-api`, with `webhooks` or a product skill added as needed.

3. **Pick how events arrive.** Notifications delivered by HTTP push belong to `zoom-webhooks`. Low-latency delivery over WebSocket belongs to `zoom-websockets`.

4. **Cover authentication.** The `zoom-oauth` skill handles OAuth implementation for all grant types.

5. **Decide whether an AI layer is involved.** Deterministic automation, configuration or reporting with explicit control over requests stays with `zoom-rest-api`. AI-driven tool workflows over Zoom data, such as AI Companion or agents, go to `zoom-mcp`, and AI-driven Whiteboard workflows over Zoom Whiteboard MCP go to `zoom-mcp/whiteboard`. An enterprise AI system that needs a stable API core plus an AI tool layer uses `zoom-rest-api` and `zoom-mcp` together.